An earnings update needs a company and a reporting period before work can start. The company can be given by name or by ticker, and the quarter in a form like Q2 FY25 or Q3 2024. If the input lacks them, the instruction is for Claude to ask the user which company and which quarter to analyze. This is Step 1, "Gather Information", of the earnings command in the equity-research plugin of Anthropic's anthropics/financial-services repository.